A video editor automates export settings on a 3840x2160 monitor and shrinks each screenshot to 1280x720. Boxes that look easy to hit on his screen keep getting missed.

Anthropic's May 13, 2026 guide "Best practices for computer and browser use with Claude" shows how much is lost: screenshots from 4K+ displays compressed to 720p shed significant detail, and a 16px checkbox at 3840x2160 becomes roughly 5px at 1280x720. Anthropic has observed that performance degrades as source image scale increases and more compression is needed.

For very high-resolution displays, the guide suggests considering Claude Opus 4.7, which has a higher resolution limit than previous models. If he stays on a Claude 4.6 model, he can capture at a lower DPI, use display scaling to enlarge UI elements, or focus the screenshot on the relevant portion of the screen instead of the full display.